**Q: We use Claude to poke at our web app in a browser. Can it see devtools-style output such as errors and failed requests? Should each read return the full log?**

It can once you enable two members of the browser use tool on the Claude API, both off by default:

```json
{
  "type": "browser_toolset_20260801",
  "configs": {
    "read_console": { "enabled": true },
    "read_network": { "enabled": true }
  }
}
```

`read_console` gives the tab's log, warning, and error lines. `read_network` gives its network requests with method, URL, status, MIME type, and timing. Neither returns the full history: your application sends only what accumulated since the last read, one line per entry. Both accept an optional `tab_id`.